Activating a different profile doesn't change the credential that goes out from a shell prepared for Claude organization administration. There, both the `ant` CLI and the SDK send the same exported admin token with each call, whichever stored sign-in is active. Two conditions produce this behavior: the token is exported as `ANTHROPIC_AUTH_TOKEN`, and no API key variable competes with it. An API key left in `ANTHROPIC_API_KEY` is used in preference to the token, so that variable has to be unset first.